While mocking Anthropic's API for integration tests, Nadia set up a PATCH handler for changing a person's record. Her TypeScript code calls the SDK's update method, and the handler never fires.

User profiles in the Anthropic TypeScript SDK live at `client.userProfiles`, and `update` sends POST, not PUT or PATCH, to /v1/user_profiles/{user_profile_id}. Her mock needs a POST route there. The same path serves `retrieve` with GET and `delete` with DELETE, while /v1/user_profiles serves `create` with POST and `list` with GET.

```ts
client.userProfiles.create({ ...params })                  // -> UserProfile
client.userProfiles.retrieve(userProfileID, { ...params }) // -> UserProfile
client.userProfiles.update(userProfileID, { ...params })   // -> UserProfile
client.userProfiles.list({ ...params })                    // -> UserProfilesPageCursor
client.userProfiles.delete(userProfileID, { ...params })   // -> DeletedUserProfile
```

One `UserProfile` fixture type covers three of the five mocked methods: `create`, `retrieve` and `update`.